`issuer_url` and `audience` both require exact matches when Anthropic evaluates a Microsoft Entra token in Workload Identity Federation. The first sits on the federation issuer and must equal the token's `iss`, which for v2.0 tokens is `https://login.microsoftonline.com/<TENANT_ID>/v2.0`. The second sits in the federation rule and must equal the token's `aud`, which for v2.0 tokens is the client ID of the app registration that represents the Claude API audience. A mismatch in either is a common cause of failed exchanges.